To find out which systems Claude has within reach in a channel, a team member can post `@Claude what tools can you use in this channel?` whenever they like. Tools are connected to a channel by an admin, and examples include a tracker, a data warehouse, a CRM and a codebase. After that connection is made, Claude Tag can both read from the tool and take action in it without leaving the thread.